`items.scope` is a read-only nested attribute on each row of the `anthropic_effective_spend_limits` data source, part of the Anthropic Terraform provider, which reports organization members' effective spend limits. It has seven variants: `organization`, `organization_service`, `rbac_group`, `seat_tier`, `usage_tier`, `user` and `workspace`. Each variant is itself a read-only nested attribute.

```hcl
data "anthropic_effective_spend_limits" "all" {}

output "scopes" {
  value = [for row in data.anthropic_effective_spend_limits.all.items : row.scope]
}
```